Finding a cluster's API endpoint is part of installing self-hosted Claude Managed Agents sandboxes on Kubernetes, and the steps differ by cloud. EKS takes two: `aws eks describe-cluster --name CLUSTER --query cluster.endpoint` yields a URL, and every address that the URL's host name resolves to is needed. GKE takes one, because `gcloud container clusters describe CLUSTER --format 'value(endpoint)'` outputs the address itself. The results are entered as `/32` ranges under `egress.clusterCIDRs` in the `cma-sandboxes` Helm chart's settings file, which keeps sandboxes off them.